A sales team may want to surface action items from calls, identify deals that are at risk, prepare for meetings with the full conversation history, or spot patterns across its members' interactions. These four tasks appear together as the named uses of one sales plugin in the Claude marketplace on claude.com. They come from the listing for Sybill, which presents them as things to do with Sybill connected to Claude.